**Locking telemetry export settings during a change freeze**

During a change freeze on Claude Platform on AWS, wildcard denies on `aws-external-anthropic:Create*`, `Update*` or `Delete*` leave destination membership open to edits: workspaces can still be attached and detached. Closing that gap means denying `AddTelemetryDestinationWorkspace` and `RemoveTelemetryDestinationWorkspace` by name. To shut every write route under `/v1/organizations/telemetry_destinations`, also deny `TestAccountTelemetryDestination`, `DeleteAccountTelemetryDestination`, `UpdateAccountTelemetryDestination` and `CreateAccountTelemetryDestination`, for six actions in total.